Old and new connectors coexist for a while during the replacement of a beta MCP tunnel in Claude Enterprise. The overlap exists because the replacement tunnel has a different domain, so connector URLs change and members must reconnect. An Owner adds whichever new connectors setup left out. The old ones are not touched until members have connected to the new ones. At that point an Owner removes the custom connectors aimed at the old domain, on the page called **Organization settings > Connectors**.